World Wide Technology's new pre-sales application was built mostly by business users working with Claude. At the time of Anthropic's case study, WWT was taking it through security review so that it could reach sellers across the company. Chad Bockert, SVP of WWT's AI Transformation Office, saw it as a growth story more than an efficiency one, and as the kind of project that "would have never made a priority list."